A freelance web developer has spent a busy week in Claude Code across several client projects and can't say where the tokens went. She wants something she can click through instead of a pile of logs.

Anthropic's session-report skill was written for this question. It lives at `plugins/session-report/skills/session-report/SKILL.md` in the anthropics/claude-plugins-official GitHub repository, and it generates an explorable HTML report of Claude Code session usage. The report covers tokens, cache, subagents, skills and expensive prompts. Its raw material is the set of transcripts stored in `~/.claude/projects`.

The result is a self-contained HTML report, and the skill saves it to the current working directory. If the developer is working in one client's project folder at the time, the report file appears in that folder.